Having already deleted the Claude mobile app doesn't prevent someone from cancelling a Pro, Max, or Ultra subscription that they started in it, because the app store offers a way to unsubscribe. Former Claude for Android users follow the Play Store instructions titled "Cancel, pause, or change a subscription on Google Play". Those who signed up in Claude for iOS use the App Store instructions named "If you want to cancel a subscription from Apple".